`url` and `expires_at` are the two fields to read after creating a Verification Portal enrollment link with the Claude API's `POST /v1/user_profiles/{id}/action_urls`:

```json
{
  "type": "user_profile_action_url",
  "url": "https://portal.anthropic.com/enroll?enrollment_token=...",
  "expires_at": "2026-03-15T11:00:00Z"
}
```

`url` is the link for the end customer who will link their user profile. Forward it unchanged. Its format can change, so it shouldn't be parsed or assembled by hand. `expires_at` gives the time the link stops working, which falls about an hour after creation.